A payments startup's operations lead kicked off a cost recalculation before lunch. He comes back, sees no new numbers, and asks Claude to run it again.

Under the tres-cost-basis skill in the TRES Finance plugin for Claude Code, Claude should look before it launches anything. The guardrail "Status check before trigger" says to check the current cost basis calculation status ahead of triggering a recalculation. If that status is already `IN_PROGRESS`, Claude is to let him know the calculation is still running.

The calculation engine runs server-side, where the skill can trigger it and read results but cannot control its internal flow. If the status shows no run underway, a separate guardrail still applies: Claude confirms with him before triggering, as it does for every mutation.